When is it safe for a Claude API harness to rebuild `system` and `tools` without breaking preserved thinking's prefix check? At the start of a new conversation, at a reset the user invokes, or on a post-compaction request carrying no thinking blocks. Moving to another model is missing from that list. Text rebuilt at a switch breaks the prefix once it carries over to later requests on the model that produced the blocks, and giving each model its own fixed prompt can cause a break as well. The three safe points are called declared boundaries.